**The first approval gate in `ncr-writeup`**

The first of two approval gates in Claude for Manufacturing's `ncr-writeup` skill comes before the nonconformance report (NCR) is final. At this gate a quality owner confirms four things: the finding, the cited requirement, the suspect scope and the containment plan. The NCR carries a field named `approval_state`, and the plugin's `root-cause-capa` skill blocks anything customer-facing until that field reads `approved`.